Suppose you ask Claude in a chat to summarize your Gmail inbox. The summary that Claude writes is pulled into your monthly recap, while the emails themselves stay out. Files from Google Drive and content from other connected services follow the same rule: the raw item is not incorporated, but whatever Claude wrote about it in the chat may be. The monthly recap is the Claude feature that shows how you have been using Claude, and it appears for Free, Pro, Max, and Ultra users who have memory turned on.